During a code review, Hannah sees that a colleague's Terraform block for listing a Bundle's Slack attachments sets no beta header values at all. She wonders whether the request will be missing the experimental flag it needs.

It will not. The `anthropic_beta_claude_tag_bundle_targets` data source in the Anthropic Terraform provider always sends `experimental-claude-tag-2026-10-21` in the `anthropic-beta` header, so nobody has to add it by hand. Any values set in the provider's own `betas` go into that header as well.

If one lookup needs extra header values, the data source takes an optional `betas` argument, a List of String. Those values are added on top of `experimental-claude-tag-2026-10-21` and the provider's `betas`; they do not replace either. Hannah approves the block as written. The provider is in public beta, so this behavior may change.